Someone who wants a Claude API workspace's inherited rate limits along with its overrides needs more than the default listing, which covers overrides only. The fuller view has one entry for each group that the workspace can see and that has organization-level limits, whether or not the workspace overrides anything in it, with inherited values and overrides both shown. To get it, call the beta List Workspace Rate Limits endpoint, `GET /v1/organizations/workspaces/{workspace_id}/rate_limits`, with the query parameter `include_inherited` set to `true`.